A Console Admin API key is created in the Claude Console by someone with the organization's admin role. Sign in, go to `platform.claude.com/keys/admin-keys` and click **Create admin key**. Name the key, select a key expiration and click **Add**. The Console then displays the secret, which starts with `sk-ant-admin01-`. Copy it into a secrets manager, because the full secret is shown only once.